**Can the MCPJam connector start the stdio MCP server on my laptop?**

No. The MCPJam connector for Claude accesses hosted project resources, and it does not launch local stdio servers on your computer. What Claude reaches through it is the content of your MCPJam projects, including the MCP servers saved there, their tools, your evaluation suites, and the results and traces of evaluation runs. Asking Claude to spin up a stdio server on your own machine is outside what this connector does. Because its scope is the hosted project, it requires an MCPJam account and access to a project.